**Q: Claude sent several computer toolset calls in one turn and the second one failed. Should my loop carry on with the rest?**

No. With the `computer_toolset_20260801` toolset, a single turn may carry several member calls, one per action, and they run sequentially in block order. After the first failure the remaining calls are not run. Each is instead answered with `is_error: true` and the contract's `"Not executed: …"` text. The reason is that every later action assumed the earlier one had worked. The computer-use-best-practices demo in anthropics/claude-quickstarts shows this handling in `loop.py`. Its README points out that this is the same batching that the demo's `computer_batch` tool provides for the explicitly defined `computer` tool, done natively by the toolset.